**A disabled channel when Claude Tag has no per-channel switches**

An admin investigating "Claude is disabled in this channel" may find that Claude Tag's **Slack** page offers one switch for channels rather than a switch per channel. In that arrangement, the message means that either this one switch is off or the workspace the channel belongs to has been turned off separately. The place to look is the **Slack** row on the **Channels** tab at `claude.ai/admin-settings/claude-tag`, and the control that needs to be on is called **Respond in channels**.